Data efficiency matters at two stages for a language model such as Claude: pretraining, the initial training on a large unlabeled text corpus, and inference. Bigger units of text improve it at both stages, which is why they get used when possible. A never-before-seen or uncommon word is the case where finer pieces help, because they let the model handle it. The units in question are tokens, larger ones serving efficiency and smaller ones covering unfamiliar words.